Memory for Claude Managed Agents is a built-in, intelligence-optimized memory layer. Anthropic describes it as balancing performance with flexibility. According to Anthropic, the layer is optimized against internal benchmarks for a particular kind of workload: long-running agents that improve across sessions and that share what they have learned with each other.